A developer tuning a newsletter-writing tool on `claude-sonnet-4-6` wants to see exactly what guidance a stronger model gave, so he can judge whether it improves the outlines.

With the Claude API's advisor tool (beta `advisor-tool-2026-03-01`), the request's model consults an advisor model named in the tool definition, and the outcome arrives in an `advisor_tool_result` block. Readable advice requires an advisor that returns plaintext, as Claude Opus 4.8 does, and `claude-opus-4-8` is a valid advisor for `claude-sonnet-4-6`. The block's `content` then has type `advisor_result` with two fields, `text` and `stop_reason`. Other advisors, such as Claude Opus 5.6, return encrypted output, so the Python code checks the type first:

```python
response = client.beta.messages.create(
    model="claude-sonnet-4-6",
    max_tokens=4096,
    betas=["advisor-tool-2026-03-01"],
    tools=[{"type": "advisor_20260301", "name": "advisor", "model": "claude-opus-4-8"}],
    messages=[{"role": "user", "content": "Outline this week's newsletter."}],
)
for block in response.content:
    if block.type == "advisor_tool_result" and block.content.type == "advisor_result":
        print(block.content.text, block.content.stop_reason)
```